A developer at a recipe publisher, Mei, is validating payloads before sending them. One nested place in her request takes pieces of content, and her editor labels its type with a long name. She wants to know which kinds of pieces are allowed there.

That type is `BetaContentBlockSourceContent` in the Claude API beta Messages reference. It is a union, meaning a value must match one of several listed types, and it lists only two: `BetaTextBlockParam` and `BetaImageBlockParam`. A value is therefore either a text block or an image block.

This is much narrower than the general `BetaContentBlockParam` union, which includes text, image and `BetaRequestDocumentBlock` types plus 21 more. Mei's validator accepts exactly two shapes wherever `BetaContentBlockSourceContent` is expected, and it flags a document block there as not matching the type.